Twice this month, a florist's customer received two delivery confirmations by text. The shop's agent asks the backend to send these texts, and both duplicates followed a lost connection, after which the backend reread past events and acted on every request in them.

A Claude Managed Agents client fetches the session's event history on reconnect because the live stream doesn't replay. That history contains old calls as well as unanswered ones, so each needs sorting:

- A call that already has a result should not be started.
- A call that the client's own record shows it started should not be started again.
- The remaining calls should be answered.

The second rule requires the backend to keep its own record of calls as it begins them. For a custom tool such as the text sender, the answer is a `user.custom_tool_result` event. Sessions using async tools have separate reconnection guidance.